When a contributor to Anthropic's Claude for Legal project learns of facts or circumstances that would make their representations inaccurate in any respect, they have agreed to tell Anthropic, PBC. Those representations include statements such as being legally entitled to grant the license and having originally created each Contribution. The commitment covers what the contributor becomes aware of. It is set out in section 8, Notification, of the Individual Contributor License Agreement v2.2, published as CLA.md in the anthropics/claude-for-legal GitHub repository.